**How did the Claude Science desktop app sign in to Anthropic?**

The Claude Science desktop app authenticated with Anthropic's servers using OAuth tokens. That OAuth authentication is intended exclusively for purchasers of Claude Pro, Max, Team and Enterprise subscription plans. The support article "Logging in to your Claude account" on support.claude.com has more information about how users authenticate with OAuth tokens. Keep in mind that the desktop app has closed: access ended on December 16, 2026 (January 8, 2027 for Enterprise), and Claude Science is now part of Claude.